An insurance quoting back end written in Java runs with `AWS_REGION` exported in its shell, yet the Claude client reports an error because it has no region. The same shell works for a colleague's Python script.

Java is the exception among the SDKs for Claude Platform on AWS, whose client is in beta. The Java SDK reads the environment only when the code calls `AwsBackend.fromEnv()`. `AwsBackend` is the Java SDK's entry point for the platform, and code that skips `fromEnv()` does not pick up the exported variable.

`AwsBackend.fromEnv()` uses the default AWS Region provider chain, AWS's standard lookup for a region. That chain also checks the AWS config file and EC2 instance metadata, which helps when the quoting service later moves onto an EC2 instance.

The developer has two fixes: call `AwsBackend.fromEnv()`, or set the region explicitly with `.region()` when creating the client. No default region exists to fall back on.